**`connection_max_attempts` and `connection_retry_delay_ms` (Zoom plugin RTMS bot example)**

`connection_max_attempts` and `connection_retry_delay_ms` control how an RTMS (Real-Time Media Streams) bot retries its initial WebSocket connection. They appear in the RTMS bot example of the `rtms` skill in the Zoom plugin, a partner-built Claude plugin in anthropics/knowledge-work-plugins. The attempt count defaults to 5. The example advises raising it on slow or congested networks and lowering it when failures must be detected fast. The delay defaults to 5000 ms (5s), and should go up with high network latency and down on a local, low-latency network.

```javascript
connection_max_attempts: 5,
connection_retry_delay_ms: 5000,
```